If the environment variable `ANTHROPIC_API_KEY` holds a key, Python code does not have to pass that key explicitly when creating a Claude client, because the `anthropic` SDK uses that variable by default. The shorter setup looks like this:

```python
import anthropic

MODEL = "claude-haiku-5-5"
client = anthropic.Anthropic()
```

Writing `api_key=os.getenv("ANTHROPIC_API_KEY")` inside the parentheses, after `import os`, spells out the same default. The explicit form, with `claude-haiku-5-5` as the model, appears in the Claude Cookbook guide "Classification with Claude", published May 19, 2024.